Nadia builds booking software for small gyms, mostly on an aging laptop that she also uses for video calls and design work. She has been running Claude Code on that laptop and wonders whether the same agent could do its work somewhere other than her own hardware, since all her projects live on GitHub anyway.

A Claude Code cloud session is what she is looking for. It is still a Claude Code session, but it runs on cloud infrastructure instead of on her machine, and it works with code from her GitHub repositories. For Nadia that means the work on her booking app happens remotely against the repository she keeps on GitHub. She can begin one at claude.ai/code, pick the repository, and describe the change she wants.